**Do I have to upload my custom skill to claude.ai before I can try it in Claude Code?**

No upload is needed. Copy the skill folder into `~/.claude/skills/` on your machine, so that a skill named `my-skill` has its instruction file at this path:

```text
~/.claude/skills/my-skill/SKILL.md
```

Then start `claude` from your terminal in any project and try the skill out. That directory isn't the only place Claude Code looks: it also loads skills from a project's own `.claude/skills/` folder and from plugins. Trying the skill in Claude Code fits after checking its files and before uploading it.